Staying well under the request caps of Claude Managed Agents (beta) does not rule out running short of tokens. A handful of sessions may take few API calls to start, yet the model inference happening inside them consumes the organization's standard ITPM/OTPM limits (input and output tokens per minute). The calls to the Managed Agents endpoints are metered by something else, apart from Messages API token limits: per-organization request-per-minute (RPM) limits.